**How self-hosted Claude Managed Agents connects to MCP servers**

Model Context Protocol (MCP) servers supply agents with tools that act on other systems, an issue tracker being a typical case. They suit two situations: agents need to read or update data in a service that your team uses, or they need internal tools that can be reached only from your network.

In self-hosted Claude Managed Agents, your own server makes the MCP connections from inside your network. Agents can therefore use internal tools without an MCP tunnel. Access to the self-hosted product is requested through your Anthropic account team.

An allowlist governs every connection. The server contacts only the hosts on that list, and the list is empty at the start, so no MCP server is usable until you name its host. The work follows a fixed sequence. You add the host to the settings file, apply the change, and then put the MCP server's URL on the agent with the MCP connector and save the agent. Saving an agent whose host isn't listed fails with a `400` error and the message `MCP server URL host "{host}" is not allowed`.

Being on the allowlist doesn't settle where the server may connect. By default, an allowed hostname is reached only at a public address. A name that resolves only to private addresses passes the check at save time, yet the agent's MCP tools are missing. Internal MCP servers consequently need additional configuration, either as a private hostname or as a private IP address.